A review board staff member has just received an investigator's account of an unexpected problem in a trial. She wants to know who else the protocol expects to be told and which date starts the count.

The example text in Section 8.4.2 of the NIH/FDA protocol template, part of Anthropic's clinical-trial-protocol skill in the anthropics/healthcare repository, says all unanticipated problems (UPs) should be reported to appropriate institutional officials (as required by the institution's written reporting procedures), the supporting agency head or designee, and the Office for Human Research Protections (OHRP).

This deadline runs from the Institutional Review Board's (IRB's) receipt of the investigator's report. The other two deadlines in the same example timeline run from when the investigator becomes aware. The template gives no number of days, only `<insert timeline in accordance with policy>`, so the completed protocol should show the limit set by policy.